**My handler marks a streamed Claude reply as done when it sees `content_block_stop`. That's the end, right?**

No. In the Messages API, `content_block_stop` closes a single content block, meaning one piece of the reply holding one kind of content, such as text. Another block may follow, and the `message_delta` events with the stop reason and token count come after that. The final event is `message_stop`, and only when it arrives does your app have everything Claude sent.

Even `message_stop` doesn't prove the answer is finished. If the reply runs into the `max_tokens` length limit in your request, the stream still closes with `message_stop` although the text is cut short. Check the reply's `stop_reason` to tell the two cases apart.